**Q: I've got a Flutter screen and I want it to reflect what happens in a Zoom Video SDK session. Is there a recommended order for calling things and refreshing the screen?**

There is. The video-sdk skill of the partner-built Zoom plugin, in Anthropic's knowledge-work-plugins repository, gives a four-step pattern for the Zoom Video SDK Flutter wrapper:

1. Resolve the helper or session object.
2. Invoke the async method.
3. Process the event callback and state transitions.
4. Update the UI or store from the event payload.

A helper here is one of the wrapper's domain helpers, for example the one for audio or chat. In this pattern the screen update comes last and draws on the event payload. Those events travel through the wrapper's event channel, which uses `ZoomVideoSdkEventListener` and `EventType` constants.